**What's a safe way to decode tool call arguments from a Compliance API local session transcript in Python?**

Test `truncated` first, then parse. On the local session messages endpoint, a `tool_use` block's `input` arrives as a JSON-encoded string, such as `"{\"file_path\":\"tests/auth_test.py\"}"`, and not as an object. When the byte cap cuts that string short, what remains is no longer valid JSON.

```python
import json

def tool_args(block):
    if block["type"] != "tool_use" or block["truncated"]:
        return None
    return json.loads(block["input"])
```

For the blocks this function skips, request the transcript again with a higher `tool_use_input_max_bytes`. The default is 10,000 bytes, and `-1` returns up to the server maximum of about 1 MiB. Keep the check after refetching, since an input can exceed even that.